Claude Code offers five ways to set the model, listed here in order of priority:

1. `/model <alias|name>` switches immediately during a session, and `/model` with no argument opens the picker.
2. `claude --model <alias|name>` sets the model at startup.
3. The `ANTHROPIC_MODEL` environment variable takes an alias or name.
4. The `model` field in a settings file configures it permanently.
5. `ANTHROPIC_DEFAULT_MODEL` sets the default for new sessions.

An alias is a short value such as `opus` or `sonnet`. For example, start on Opus:

```bash
claude --model opus
```

Then switch from inside the session:

```text
/model sonnet
```